**`CitationsWebSearchResultLocation`**

`CitationsWebSearchResultLocation` is one of the block types in a response where Claude has used its built-in web search tool (`web_search_20250305`). It gives the specific text citations that support Claude's statements. This distinguishes it from `WebSearchResultBlock`, which describes an individual search result by title and URL. The Claude Academy course "Claude with Google Cloud's Vertex AI" lists it among the five block types of a web search response.